**Test plan: message history in a hand-written Claude tool loop**

These cases target a loop on the Claude Messages API without Resumable Messages (beta). The fixture is a mixed `tool_use` response: one client call that our code runs and one server call, such as `web_search`, that is still waiting.

| Case | Assertion | What it guards against |
| --- | --- | --- |
| Result count | Every client `tool_use` block has a `tool_result`. | A 400 `invalid_request_error` including `` `tool_use` ids were found without `tool_result` blocks immediately after `` |
| Leading content | Nothing precedes the `tool_result` blocks. | The same error text, from its second cause |
| Tool list | The follow-up's `tools` equals the previous request's. | A 400 that, for web search, includes ``but no `web_search` tool was provided`` |
| MCP call | If the waiting block is `mcp_tool_use`, `mcp_servers` is repeated. | An incomplete follow-up |
| Container | If the response includes a `container`, its ID is sent back. | An incomplete follow-up |
| History | The first response, our `tool_result` message and the next response remain three messages, in that order. | Merged or reordered history on later requests |
| Pairing | A `web_search_tool_result` is matched by its `tool_use_id` to the call's `id`. | Looking for call and result in one response |

The pairing fixture should place the result block first in the next response's `content`, which is where it arrives when Claude called the server tool directly.

One test is absent on purpose: detection of the waiting call. A loop that always returns the assistant `content` unchanged, a user message holding only `tool_result` blocks, and the same `tools` does not need it. The API adds the results to Claude's unfinished turn, runs the waiting tool and continues.